**`InputExamples`: a slice of maps on a Go tool definition**

`InputExamples` has the type `[]map[string]any` and belongs to `anthropic.ToolParam` in Anthropic's Go SDK. Every map in the slice is one example input for the tool. For a Claude API tool whose input schema has a string property called `order_id`, an example maps that key to a string such as `"A-1001"`:

```go
InputSchema:   anthropic.ToolInputSchemaParam{Properties: map[string]any{"order_id": map[string]any{"type": "string"}}, Required: []string{"order_id"}},
InputExamples: []map[string]any{{"order_id": "A-1001"}},
```

The field is plain and non-beta, so the request needs no beta header for it.